# Choosing a way to monitor Cowork

Organizations on Claude Team or Enterprise plans whose members see Chat and Cowork as separate options have three monitoring tools for Cowork. They differ in what they show, which plans have them, and which sessions they reach.

**To see events in existing security tooling, use OpenTelemetry.** Owners on Team and Enterprise plans can stream Cowork events to SIEM and observability tools. Security teams gain visibility into tool calls, file access, human approval decisions, and more. This stream is no replacement for audit logging for compliance purposes.

**To see activity inside the virtual machine, use an EDR sensor.** A local session runs on the user's computer, with code in an isolated VM. Admins can run the organization's endpoint detection and response (EDR) sensor in that VM, and activity there then reports to the console that the security team already uses. The option is in beta on macOS and Windows. Sessions in the cloud, which run on Anthropic's infrastructure, aren't covered.

**To retrieve sessions, use the Compliance API.** This choice requires an Enterprise plan, where the API captures Cowork sessions via Claude, Claude Desktop, and Claude Mobile.

One more rule applies when an organization has both enabled HIPAA and turned on the Compliance API. Anthropic then captures the Cowork sessions that run on members' computers so that the organization can retrieve them through the API. The API returns sessions from the most recent 30 days. If the organization's retention period is shorter than 30 days, the API returns sessions from that shorter period instead.